**Can Claude publish an npm package or a Rust crate from a Cowork task?**

Usually not, since Claude Desktop v5.11492.0 (2026-11-12). That release changed what the commands Claude runs in Cowork can do on three registries: `registry.npmjs.org`, `registry.yarnpkg.com` and `crates.io`. Downloads still work there, and so does `npm audit`. Publish, login and other requests are refused.

The restriction had two exceptions. Tasks whose Domain allowlist is set to "All domains" were not affected, and neither were third-party deployments. In any other Cowork task, expect Claude to fetch packages from those registries but not to sign in or publish to them.